**Deciding whether the Linux streaming pattern fits the job**

The technical lead of a community orchestra's events team is planning a remote rehearsal tool. Musicians will join a video session, and the audience will watch on a separate live-streaming service. Before assigning work to a volunteer programmer, he wants to confirm which approach suits media that must leave the session and reach an outside service.

The Zoom plugin for Claude, a partner-built plugin in the anthropics/knowledge-work-plugins repository on GitHub, addresses this in the Live Streaming (Linux) example of its video-sdk skill. According to that example, the pattern is meant for when "you need to relay captured session media to an external live-streaming destination." The orchestra's plan matches that condition. The programmer would therefore follow the typical sequence the example gives for the Zoom Video SDK on Linux: capture raw audio/video, mux or encode as needed, and push to an RTMP or WebRTC destination.